**How to Download Zoom Recording Files, Following the Zoom Plugin's Recording Pipeline**

These instructions follow the recording pipeline example in the rest-api skill of the Zoom plugin, which lives in Anthropic's knowledge-work-plugins GitHub repository. They cover the part of the pipeline that runs from the notification to the completed download.

**Wait for the webhook.** Begin by subscribing to Zoom webhooks that relate to recordings, for example `recording.completed`. A webhook is an event notification sent to your app. Do not treat the end of the meeting as the moment the recording is ready: the example warns that processing delays mean a cloud recording may not be available immediately after a meeting ends.

**Fetch the files.** When the webhook comes in, use Zoom's recordings endpoints to fetch the recording files.

**Authenticate the download.** Make the download an authenticated request. The `download_url`, the address from which a recording file is downloaded, often requires an Authorization header. One of the common pitfalls that the example lists is following `download_url` with no bearer token attached. A bearer token is the access credential that a client sends in the Authorization header.

**Handle redirects.** A request to `download_url` can return a redirect response, which points the client to another address. Failing to handle such responses is also on the example's list of common pitfalls, so confirm that your download code deals with them.